# Code Review: A Flat Cache-Read Rate in a Claude Cost Dashboard

**Submitted Python change**

```python
INPUT_PER_MTOK = {"Fable 5.1": 10, "Fable 5.2": 8,
                  "Opus 5.6": 4, "Sonnet 5.6": 2, "Haiku 5.5": 0.10}

def cache_read_price(model):
    return INPUT_PER_MTOK[model] * 0.10
```

**Comment 1 (blocking).** A cache read is the reuse of prompt content stored by prompt caching, and its share of the base input price depends on the model. This function reports $1.00 per million tokens (MTok) for Claude Fable 5.1, whose real rate is $0.25, so the dashboard would be four times too high. The shares are 2.5% for Claude Fable 5.2, Mythos 5.2, Fable 5.1 and Mythos 5.1; 5% for Claude Opus 5.6, Opus 5.5, Sonnet 5.6 and Sonnet 5.5; and 10% for the remaining models.

```python
READ_SHARE = {"Fable 5.1": 0.025, "Fable 5.2": 0.025,
              "Opus 5.6": 0.05, "Sonnet 5.6": 0.05}

def cache_read_price(model):
    return INPUT_PER_MTOK[model] * READ_SHARE.get(model, 0.10)
```

**Comment 2.** Writes are missing. On Claude Fable 5.1 a 5-minute cache write is $12.50 / MTok and a 1-hour write is $20 / MTok, both above the $10 input rate.

**Comment 3.** Please add output prices per MTok: $50 for Claude Fable 5.1, $40 for Fable 5.2, $20 for Opus 5.6 and $10 for Sonnet 5.6. Fable 5.2 undercuts Fable 5.1 on input and output while keeping the same 1M context and 128K max output, and the dashboard should show that gap.

**Comment 4.** Claude Haiku 5.5 is priced *from* $0.10 input and $0.50 output. Label its row as a starting price so that readers do not take it as a fixed rate.